"First in, first out" describes a rolling way of managing the context window that chat interfaces such as claude.ai can use. It differs from the standard behavior of Claude API requests, in which each user message and assistant response accumulates and previous turns are preserved completely as the conversation moves toward the token limit.